**When AI Fluency for Scientists talks about "delegation," does it mean giving the whole job to the AI?**

It doesn't. In this beta Claude Academy course, working with AI explicitly does not mean handing over your whole job. For each piece of work, you decide which parts stay with you and which parts the AI does, and delegation is the name for making that decision well. In a research workflow, for example, you might frame the question yourself and let Claude handle the later steps, or you might keep only the interpretation of results. The lesson "Decide roles for you and the AI" walks through five such ways of dividing the work.